`SKILL.md` is the entrypoint of the Video SDK Windows skill in the Zoom plugin, the partner-built Claude plugin in Anthropic's anthropics/knowledge-work-plugins repository. The skill also has `RUNBOOK.md`, a five-minute preflight checklist for use before deep debugging. The two files differ in status: the runbook describes itself as "an operational convention (recommended), not a required skill file," and it names `SKILL.md` as the place where the skill is entered.